`SendMessage`, when Claude uses it on a completed Claude Code subagent, can make that subagent resume in the background. No new invocation of the `Agent` tool, the tool that spawns subagents, is needed. A subagent that Claude stopped with the `TaskStop` tool can be resumed the same way, on the condition that its stopped run has already exited.